`stop_reason: "pause_turn"` on a response in a Claude API message thread (beta) means you resume with an empty continue request from that response's `id`:

```json
"thread": {"type": "continue", "previous_message_id": "<previous id>"},
"messages": []
```

A new `user` message is rejected while the turn is paused. If the empty request returns a 404 error, replay the full conversation, paused response included, in a new create request. Other steps apply when the request enables Resumable Messages (beta).